Anika's export of hourly Claude spending for a hospitality group stops early in the month. Her workaround saves a bookmark and resumes the next morning, and it sometimes ends in an HTTP 410 error.

The export calls the legacy Claude Enterprise report `GET /v1/organizations/analytics/cost_report` with a `read:analytics` key, and its results are paginated. When a response has `"has_more": true`, she passes the `next_page` cursor as the `page` parameter and leaves every other parameter unchanged:

```bash
curl -G https://api.anthropic.com/v1/organizations/analytics/cost_report \
    -H "Authorization: Bearer $ANTHROPIC_API_KEY" \
    -d 'starting_at=2026-09-01T00:00:00Z' \
    -d 'bucket_width=1h' \
    --data-urlencode "page=$NEXT_PAGE"
```

She repeats this until `has_more` is false and `next_page` is null. A cursor can expire after the underlying data refreshes, which typically happens every 4 hours. The request then returns HTTP 410, and pagination must restart from the first page. New integrations should use `GET /v1/organizations/analytics/cost` instead.